To keep an artifact's first render from being held up, an administrator who decides to block Google Fonts for Claude Desktop and claude.ai should make the font request fail right away. Silently dropping traffic to `fonts.googleapis.com` and `fonts.gstatic.com` delays the page's first render. The setup that avoids this is a block configured as a fast rejection. Both hosts are optional, and artifacts use fallback typefaces without them.